The gaming, loot box and in-game currency overlay is a list of sector regimes that Claude is told to surface under the launch-review skill of Anthropic's product-legal plugin (claude-for-legal repository). It names loot-box odds disclosure (CA AB 2476-style, and Chinese, Korean, Belgian and Dutch regimes), ESRB / PEGI descriptors (In-Game Purchases, Loot Boxes, Real Gambling), state gambling law (games-of-chance vs. games-of-skill lines, sweepstakes promotions law), FTC dark-patterns guidance, and platform-store policies from Apple, Google and console stores.